**Planning secrets for a migration to your own sandbox**

List how each secret reaches the agent before moving tool execution in-house. Anything handled by MCP credentials or a host-side custom tool has a path in a Claude Managed Agents (beta) `self_hosted` environment. Anything that relies on Anthropic swapping in the value at its managed egress does not yet, because outbound traffic now leaves through a network that you control. The credentials affected are vault `environment_variable` credentials, which work in `cloud` environments only for now.